**Q: Our company is on the Enterprise plan. Which MCP servers can our engineers connect from Claude Code with `claude mcp add --web`, and who can bring in a new one?**

A: On Enterprise plans, and on Team plans as well, people using `claude mcp add --web` connect the remote MCP servers that their organization has added. Owners can add others. An engineer who wants a server that the organization hasn't added would therefore turn to an Owner. The command, announced in the claude.com changelog on Dec 3, 2026, takes a name and the server's https:// address and adds the server to a claude.ai account as a connector. It is available to people signed in with claude.ai, in eligible setups.